Support staff for a trivia-night generator doubled a session's spending cap after it stalled, and nothing moved.

The generator uses dynamic workflows in Claude Managed Agents (beta), where a workflow run executes an agent-written program that runs many agents. At the session's budget, open runs pause and the session reports `idle` with `budget_reached`, or `requires_action` if a tool call is also waiting. Raising or removing the budget normally resumes the runs it paused.

Two exceptions could explain the stall. If the session's usage includes a model with no list price, raising the budget doesn't resume the runs, and only removing it does. If a `user.interrupt` also paused the runs, the budget change alone doesn't resume them: the client then sends a `user.message` asking the agent to continue. That message returns 400 while the session is `idle` with `budget_reached`, so the budget change comes first.